**Yesterday I switched my Bedrock agent to `always_ask`. Sessions created today still run tools without asking. These are brand-new sessions, so why?**

Look at the code or job that starts them. In Claude Managed Agents on Amazon Bedrock (beta), an agent update misses two kinds of new session: those that name an older version of the agent, and those that override the agent's tools.

If the session names an older version, have it name the updated one. If it overrides tools, the override replaces the agent's tools, so set `{"type": "always_ask"}` there as well, on the toolset's `default_config.permission_policy` and on each `configs` entry naming another policy. Sessions started through a coordinator have their own requirement: the coordinator must be updated to name the agent's new version.